`outcome_evaluations` is read in the Python SDK by refetching the session and looping over the attribute. This polls the status of an outcome, the rubric-graded goal of a Claude Managed Agents (beta) session:

```python
session = client.beta.sessions.retrieve(session.id)
for ev in session.outcome_evaluations:
    print(f"{ev.outcome_id}: {ev.result}")  # outc_01a...: satisfied
```

Each `ev` exposes `outcome_id`, an identifier like `outc_01a...`, and `result`, a value such as `satisfied`. The SDK sets the `managed-agents-2026-04-01` beta header automatically on `client.beta.sessions.*` calls.